Optional protocol extensions that a Model Context Protocol (MCP) server implements are declared as a map from extension identifier to that extension's settings. Writing `{}` as the value means the extension is supported and carries no settings. An identifier cannot be a bare name: the naming rules for `_meta` keys apply as a MUST, and the prefix is mandatory, as in `io.modelcontextprotocol/tasks`. Version 2026-07-28 calls this map `extensions` and places it in `ServerCapabilities`.

```json
{ "extensions": { "io.modelcontextprotocol/tasks": {} } }
```